**Markers for missing strategic answers**

A demand-letter draft containing `[SME VERIFY: leverage/tone/privilege not captured in intake]` was prepared after the user skipped the strategic questions at intake. The marker goes on each section that relies on those missing answers. Skipping is respected, yet it does not switch off the pre-draft gate, and the user gets a second prompt about finishing the strategic block before drafting begins. This handling belongs to the demand-draft skill and its `/demand-draft` command, which work from the intake written by `/demand-intake` in Anthropic's claude-for-legal repository.